**Did the user press Stop, or did the agent finish?**

Mei runs a coding tutor built on the Claude Agent SDK for Python. Its Stop button calls `ClaudeSDKClient.interrupt()`, and she tracked cancellations with her own boolean flag, which sometimes fell out of step with what really happened.

Version 0.2.126 added `terminal_reason` to `ResultMessage`, so she can read why the query loop ended from the result itself. Its values include `"completed"`, `"max_turns"`, `"aborted_streaming"` and `"aborted_tools"`, among others. Either of the two aborted values means the turn was cancelled via `ClaudeSDKClient.interrupt()`.

```python
def was_cancelled(result: ResultMessage) -> bool:
    return result.terminal_reason in ("aborted_streaming", "aborted_tools")
```

Mei deleted her flag and shows a separate notice for `"max_turns"`. The field mirrors `SDKResultMessage.terminal_reason` in the TypeScript SDK.